**Q: What are the main levers for better accuracy on image analysis with Claude?**

Three prompting techniques can dramatically improve accuracy when you send images through the Claude API:

- **Detailed guidelines and analysis steps.** Tell Claude how to examine the image instead of only asking for the answer.
- **One-shot or multi-shot examples.** Include one example (one-shot) or several (multi-shot) that show the kind of analysis you want.
- **Smaller steps.** Break a complex task into parts that Claude works through in order.

As an illustration, a marble-counting prompt can spell out a counting method, or it can include a sample image with its correct count stated. These are the same techniques that work for text prompts.